"Last studied: nine days ago" reads the profile of a fashion label's pattern maker, who worked through Claude course lessons that very morning. The Java back end fills the label from `updatedAt()`.

That accessor returns the `updated_at` field of a Claude Academy enrollment in the Admin API, spelled `UpdatedAt` in C# and Go and `updatedAt` in PHP. It holds whichever of these is latest:

- when Claude Academy recorded the enrollment
- when its status or badge last changed
- when the member moved it to your organization

Going through lessons doesn't change the value unless the status changes, so a member who stays `in_progress` can study daily without moving it. The field doesn't measure activity, and enrollments don't include lesson progress or time spent either. "Record last changed" is the accurate label.